**Q: I just finished initializing a protocol with the clinical-trial-protocol skill (anthropics/healthcare). I figured initialization itself would already be listed under `completed_steps` in the metadata file. Shouldn't it be?**

No. In a newly created `waypoints/intervention_metadata.json`, `completed_steps` is an empty array. The field that shows initialization has happened is `protocol_status`, which is set to "initialized". A third bookkeeping field, `created_date`, holds a date in YYYY-MM-DD format. The skill's template ends with these three lines:

```
"created_date": "YYYY-MM-DD",
"protocol_status": "initialized",
"completed_steps": []
```

An empty `completed_steps` next to the status "initialized" is therefore what the skill's initialization step tells Claude to write when it first creates the file.